Priya, an operations lead at a logistics firm, has planned a plugin for her dispatch team and now has to write the actual files. She knows what each piece should do but has no idea which folder it goes in or which fields it needs.

The document for this stage is `component-schemas.md`, a reference file of the create-cowork-plugin skill. That skill belongs to the cowork-plugin-management plugin in Anthropic's GitHub repository anthropics/knowledge-work-plugins. The file gives detailed format specifications for every plugin component type, including skills, agents and hooks, and it is meant to be consulted when implementing components in Phase 4. Priya can find it at this path:

```
cowork-plugin-management/skills/create-cowork-plugin/references/component-schemas.md
```

For each component she builds, she looks up its location, its file format and its fields there. Skills and agents are Markdown with YAML frontmatter, and hooks are JSON.